**Questions and answers: channels and events in the Chatway plugin**

*How does the plugin reach Chatway?*
Shopify Customer Support by Chatway, a Claude marketplace plugin, includes a Chatway connector that connects to `mcp.chatway.app`.

*Which skills come with that connector?*
There are six: `chatway-shopify-orders`, `chatway-shopify-pre-purchase`, `chatway-ai-reply-assistant`, `chatway-customer-context`, `chatway-connect-channels` and `chatway-real-time-events`. The last two are the subject of the answers below.

*Which channels can be connected to a Chatway inbox through the plugin?*
The `chatway-connect-channels` skill connects four of them: WhatsApp Business, Facebook Messenger, Instagram and email.

*Does that skill know what is already set up?*
It checks which channels are already connected. Explaining the requirements of each channel is also part of its job.

*What does the plugin do across those channels?*
Its listing states that it prioritizes tickets and uncovers recurring complaints across website live chat, WhatsApp Business, Instagram DMs, Facebook Messenger and email. Website live chat appears in that list of five, in addition to the four channels that the connection skill names.

*How does it learn about new activity?*
The `chatway-real-time-events` skill subscribes to Chatway MCP Events and handles the event callbacks that come in.

*Which events are covered?*
The examples given for the skill are a new conversation, a message from a visitor, an assignment, a resolution and a request for handoff to a human.